Dmitri is adding a company-colored backdrop to a sales kickoff call. He has the picture as an encoded text string and wants to know whether that is the format to hand over.

It is not. The Zoom Apps SDK method `drawImage`, which adds backgrounds, overlays or borders in the Layers API's immersive mode, takes a standard JavaScript `ImageData` object, not base64. The Zoom plugin's guide in Anthropic's `knowledge-work-plugins` repository gets that object by drawing on a canvas and calling `ctx.getImageData()`:

```javascript
const canvas = document.createElement('canvas');
canvas.width = 1280;
canvas.height = 720;
const ctx = canvas.getContext('2d');
// ... draw on canvas ...
const imageData = ctx.getImageData(0, 0, canvas.width, canvas.height);

const { imageId } = await zoomSdk.drawImage({
  imageData,
  x: 0, y: 0,
  zIndex: 0
});
```

The call returns an `imageId`. Dmitri should save it, since `clearImage()` later uses that ID to remove the backdrop.